**`workflows.enabled.inline_agents` in the `anthropic_beta_agents` data source**

`items.multiagent.multiagent_20261001.workflows.enabled.inline_agents` is a read-only attribute of the `anthropic_beta_agents` data source in the Anthropic Terraform provider (`anthropics/anthropic`, public beta). It reports whether a workflow run's plan can define inline agents, which are agents that are not saved. The attribute holds two nested attributes, `disabled` and `enabled`. The schema lists no fields inside either of them.

```text
items.multiagent.multiagent_20261001.workflows.enabled.inline_agents
  disabled  (Attributes, no fields listed)
  enabled   (Attributes, no fields listed)
```